**PgBouncer transaction mode and the Managed Agents 0.20.0 upgrade**

PgBouncer in transaction mode, including the one built into Azure, calls for action before you upgrade self-hosted Claude Managed Agents to 0.20.0. Change how your servers connect to the database first, or sessions can end permanently. A related check covers database connection strings that you wrote yourself: look them over for forms that stop your server from starting on the new release.